The cleanup step of the Zoom plugin's Video SDK Linux session-join example (anthropics/knowledge-work-plugins) runs after the GLib main loop exits. If `isInSession()` is true, the bot calls `leaveSession(false)` and pauses 500 milliseconds so the leave can complete. It then cleans up the SDK, destroys the SDK object and deletes its delegate.

```cpp
if (video_sdk_obj->isInSession()) {
    video_sdk_obj->leaveSession(false);
    
    // Wait a bit for leave to complete
    std::this_thread::sleep_for(std::chrono::milliseconds(500));
}

video_sdk_obj->cleanup();
DestroyZoomVideoSDKObj();

delete delegate;
```